A 6-day outlook and a 24-hour forecast come from different widgets in the Tomorrow.io Weather MCP App for Claude. Someone who wants current conditions and the six days ahead, for any location, is served by the Weather Forecast widget. For a quick snapshot, with the 24-hour forecast written in natural language and today compared against yesterday, the matching widget is Weather Summary.